A scheduled task, a watched pull request, and a thread waiting on a usage limit are examples of what can bring plan usage back in Claude Code Projects, the public beta feature in which Claude runs related tasks as threads from one conversation. Unless something like that wakes it, nothing is drawn from your plan by an idle project.